Sorting downloaded records by date in a spreadsheet, then deleting the rows from before a chosen day, has become a chore for an analyst at a ski-resort booking site who wants a timeline of security sign-offs.

The Compliance API Activity Feed on Claude Platform accepts query parameters for both steps. `created_at.gte` sets the earliest `created_at` to return, and `order=asc` puts the oldest activities first. This request for Security posture activities (changes to attestations, people's recorded statements about security controls) uses `curl -G` with one `--data-urlencode` per parameter:

```bash
curl --fail-with-body -sS -G \
  "https://api.anthropic.com/v1/compliance/activities" \
  -H "x-api-key: $ANTHROPIC_COMPLIANCE_ACCESS_KEY" \
  -H "anthropic-version: 2026-10-21" \
  --data-urlencode "activity_types[]=org_security_control_attestation_updated" \
  --data-urlencode "created_at.gte=2026-10-20T00:00:00Z" \
  --data-urlencode "order=asc" \
  --data-urlencode "limit=5000"
```

The Compliance Access Key must cover the organization and hold `read:compliance_activities` or `read:org_audit`.